**I've written social studies units for years, and vague restatements of standards bother me. What does k12-lesson-plan-creation do with the standard once it has it?**

The `k12-lesson-plan-creation` skill, part of Anthropic's k12-teacher-skills repository, uses the Learning Commons Knowledge Graph to find the authoritative standard statement for the topic and grade band. Its stated reason is to ground the lesson in the actual standard instead of a paraphrase.

Claude is told to put the verbatim statement text in the lesson plan header under `**Standard:**`. That statement is also meant to anchor two parts of a Social Studies lesson: the compelling question and the formative task.